**Questions and answers: familiar keystrokes that changed in Claude Code**

*I pressed Down and Enter to confirm `/clear` in a subagent's view, and the answer was No. Why?*
Claude Code 2.1.331 (November 23, 2026) reordered that question to list Yes first. It still starts on No, so Down then Enter answers No. The same reordering covered `/compact` and `/rewind` in a subagent's view, and the question for stopping auto-connect in `/ide`.

*Why did key 2 refuse a permission request in VS Code?*
The 2.1.331 release trimmed certain permission cards to two choices, Yes and No. This happens when the setting `allowManagedPermissionRulesOnly` is set and the card would offer an allow rule. Key 2 on such a card means No.

*I saved a proposed diff in VS Code and the edit was not applied.*
Since 2.1.331, a save counts as acceptance only after you have clicked or typed in the proposed (right) side of the diff. Watch for the notification: it appears when a save is refused or when a close with Save applies nothing.

*A diff from my terminal session opened in VS Code, but my typing stayed where it was.*
That release changed such diffs to leave keyboard focus alone. Click Accept, or answer in the terminal.

*Why does `/permissions` reject the rule I typed?*
Version 2.1.332 (November 25, 2026) improved `/permissions` to refuse a rule that would be skipped at the next start, and to show the reason. Typing `rm -rf` with no tool name is one example.